**Questions and answers: fleet readiness for local MCP servers**

*What should an organization be able to confirm about Model Context Protocol (MCP) servers on its managed machines?*

Five things. It maintains an allowlist of approved servers and publishes the acceptance criteria. It inventories MCP client configurations continuously. It has documented a default isolation posture for local servers. It keeps audit logs of MCP activity. It can block one specific server's egress (outbound network traffic) and rotate that server's credentials across the whole fleet.

*When is the last capability used?*

It is used in a fleet incident, when a widely used local server, or the SDK inside it, proves vulnerable.

*What does the response to such an incident consist of?*

The organization locates every instance through its inventory. It blocks the server's egress at the proxy or firewall for the duration of the response. It rotates each credential that the client configurations handed to that server. It distributes the fixed version, pinned, through its approved channel.

*Is blocking egress enough without rotating credentials?*

No. Both steps belong to the response: the block holds while the team works, and rotation covers every credential the vulnerable server was given.

*Does this work count toward anything beyond security?*

It often does. Regulation of the software supply chain, such as the EU Cyber Resilience Act, increasingly expects vulnerability handling, update processes and SBOMs (software bills of materials, which list a program's components). These are the same practices that managing local MCP servers calls for.